Priya, a game developer, gave her assistant a clear description and all the relevant files, and the fix still came back wrong. She has two settings available and isn't sure which to touch.

For this case in Claude Code, Lydia Hallie's July 7, 2026 article offers one question: did Claude not try hard enough, or did it not know enough? If it didn't try hard enough, Priya should raise the effort level, which controls how much work Claude does on a request. If it didn't know enough, she should pick a larger model. The question applies once clear context has been provided.

Hallie frames the heuristic as a way to pick a starting point, not a hard rule. She also says that most of the time users shouldn't be thinking about either setting: start with the defaults and adjust when a result misses the mark.